**Why a JetBrains setup for Claude Code needs two installs**

Adding only the plugin to IntelliJ IDEA, PyCharm or another JetBrains IDE is not enough to start Claude Code. Something has to provide the `claude` command, because the plugin launches that command in the integrated terminal and attaches to it instead of shipping its own. The missing piece is the Claude Code CLI, a separate installation. Install the CLI if it isn't on the machine yet, then add the Claude Code plugin.